`index.js` is the main application file of the Zoom plugin's S2S (Server-to-Server) OAuth with Redis example. It loads `dotenv`, calls `redis.connect()` at startup, adds `express.json()` as a global middleware, and listens on `process.env.PORT` or 8080 when that is unset. The token-managing `tokenCheck` middleware is mounted in front of two routers:

```javascript
app.use('/api/users', tokenCheck, require('./routes/api/users'));
app.use('/api/meetings', tokenCheck, require('./routes/api/meetings'));
```